Two teams at an agricultural supplier compare notes. The crop-advice team wants Claude Sonnet 5.6, the catalog team wants Claude Mythos 5, and both want declined prompts passed to another model without custom retry code. Both teams use Bedrock, so they assume one setup serves them equally.

Their need matches client-side fallback, beta SDK middleware that retries a refused Messages API request on listed models. The two Bedrock options support different models, though. Amazon Bedrock and Amazon Bedrock (bedrock-runtime) share seven: Claude Fable 5.1, Mythos 5.1, Fable 5, Opus 5.5, Opus 5, Sonnet 5.5 and Haiku 5.5.

Claude Mythos 5 appears only under Amazon Bedrock. Claude Fable 5.2, Mythos 5.2, Opus 5.6 and Sonnet 5.6 appear only under Amazon Bedrock (bedrock-runtime). The crop-advice team therefore needs bedrock-runtime, the catalog team needs Amazon Bedrock, or both can choose one of the seven shared models.